**I thought Ctrl+B in Claude Code was only for sending one shell command to the background. Does it do anything for agents?**

It covers agents too. Claude Code 2.1.0, released January 7, 2026, added unified Ctrl+B backgrounding for both bash commands and agents. After that change, pressing Ctrl+B backgrounded all running foreground tasks simultaneously, so a single keypress moved every one of them and not just one command. Keep that in mind when several tasks are running in the foreground. If you'd prefer to have no backgrounding, Claude Code 2.1.4 (January 11, 2026) added `CLAUDE_CODE_DISABLE_BACKGROUND_TASKS`, which disables all background task functionality, including auto-backgrounding and the Ctrl+B shortcut.